**Q: Chicken-and-egg question. The Anthropic Terraform provider wants a workspace ID for Claude Platform on AWS, but my account has no workspace yet. Where does the first one come from, and can I pick any region?**

The first workspace comes from the AWS Console. Create it there by hand before you use the provider, then look up its ID and put it in `workspace_id`, which is a required argument when `platform = "aws"`.

The region isn't a free choice. Set `aws_region` to the AWS region of that workspace. A workspace in `us-west-2` calls for this block:

```hcl
provider "anthropic" {
  platform       = "aws"
  aws_region     = "us-west-2"
  aws_account_id = "123456789012"
  workspace_id   = "wrkspc_01AbCdEf23GhIj"
}
```

Later workspaces can come from the `anthropic_workspace` resource.